Some conversations in Aiko's coding assistant run very long, and she wants the chat view to open on the latest exchange. She requested 50 messages starting at zero and was surprised to get the greeting from the very beginning.

That is how paging works in `get_session_messages()` in the Claude Agent SDK for Python (`claude-agent-sdk` v0.1.51 and up). The function accepts `limit` and `offset` to load one window of a session at a time, and offsets apply in chronological order, oldest first. Page 0 is therefore the start of the conversation.

```python
from claude_agent_sdk import get_session_messages

def window(session_id, project_dir, offset):
    return get_session_messages(
        session_id, directory=project_dir, limit=50, offset=offset
    )
```

`offset=0` returns the earliest messages. To show the last 50 on open, she needs an offset near the end of the session, then smaller offsets to fetch older pages as the user scrolls up.